# Design note: a table for Claude chat project analytics

This note describes storing rows from Get Chat Project Usage (`GET /v1/organizations/analytics/apps/chat/projects`), a beta Claude API endpoint open to Claude Enterprise organizations with a `read:analytics` key. Each element of the response's `data` array is a `BetaAnalyticsProjectActivity` object.

**Columns on every row.** These are `project_id` (tagged as `claude_proj_...`), `project_name`, `message_count`, `distinct_user_count`, `distinct_conversation_count`, `created_at` and `created_by`. For a single-day request, `message_count` is the number of messages sent in the project that day.

**Creation columns are nullable.** `created_at` is an RFC 3339 timestamp. `created_by` is a user object with `type` set to `"user"`, a tagged `id` and an `email_address`. Both are null when the project was deleted before attribution was recorded. `created_by` has a second null case, a creator whose account no longer exists, so a row can have a timestamp and no creator.

**Breakdown columns depend on the request.** The `group_by[]` parameter splits projects by member or RBAC group. `user_id` appears only when the request grouped by `user_id`, and `rbac_group_id` only when it grouped by `rbac_group_id`. The loader must tolerate their absence.

**Key groups by id.** The display name `rbac_group_name` is null if the group was deleted or the name could not be resolved. `rbac_group_id` is the stable key, and the name is stored only as a label.

**Keep group rows out of totals.** A user is attributed to every group they held at any point in each covered UTC day. Group rows therefore overlap and can add up to more than organization-level totals. Totals belong in a separate table loaded from ungrouped requests.